`Google Cloud credentials expired or invalid` in Claude Code is fixed according to how you authenticate to Google Cloud's Agent Platform. With application default credentials, run the `gcpAuthRefresh` command named in the message or the command below, complete the sign-in, and retry:

```bash
gcloud auth application-default login
```

With a service account key file, confirm that `GOOGLE_APPLICATION_CREDENTIALS` points at a valid key. These steps don't apply when the hint says credentials are managed by this environment, and setups with `CLAUDE_CODE_USE_ANTHROPIC_GOOGLE_CLOUD` follow the Claude Models on Google Cloud (Anthropic managed) steps.